**For transcript or playback material over Zoom MCP, `get_recording_resource` is the call to make once the meeting is found, right?**

Right. The zoom-mcp skill in the partner-built Zoom plugin of Anthropic's knowledge-work-plugins repository calls this pattern "Search Then Inspect Recording Resources". Claude runs `search_meetings` first and then `get_recording_resource`, passing the meeting's ID or UUID as `meetingId`. The skill says to use the pattern when the user needs transcript-capable or playback-oriented resources after the target meeting has been identified. Its example finds an all-hands meeting within a date range:

```text
Step 1:
search_meetings
  q: "all hands"
  from: "2026-03-01"
  to: "2026-03-06"

Step 2:
get_recording_resource
  meetingId: "MEETING_ID_OR_UUID"
```